**Q: While browsing the SNOMED CT Terminology connector for Claude, I noticed a few tools named after something called Snowstorm. How many are there, and what are they called?**

There are four. Snowstorm is the backend that the SNOMED CT Terminology connector talks to, since the connector runs as a stateless proxy to a configured Snowstorm instance. The tools with the `snowstorm_` prefix are:

```
snowstorm_get_concept_native
snowstorm_list_codesystems
snowstorm_list_versions
snowstorm_search_concepts
```

These four are part of the connector's 15 tools for working with the SNOMED CT clinical terminology, and each of them is read-only.